The `anthropic.model_request` span appears in Claude API tracing for each call that the advisor tool makes to its model. API tracing exports spans for your requests to an OpenTelemetry destination, and it has covered advisor calls since December 16, 2026. The span for an advisor call carries the advisor's model and its token usage.